Two agents run behind a travel app: a quick one that fixes single bookings and a lengthy one that reworks group itineraries. Their developer hard-coded one token count at which both start shrinking their history, and wonders whether one number can suit both.

Anthropic used different settings per job when it measured context editing and compaction on Claude Sonnet 5 on August 19, 2026:

| Lever | 20-issue triage job | Long variant |
| --- | --- | --- |
| Context editing starts when the prompt passes | 20,000 tokens | 50,000 tokens |
| Context editing clears at least | 2,000 tokens | 40,000 tokens |
| Compaction triggers at | 50,000 input tokens | 80,000 input tokens |

Context editing kept the three most recent tool uses. These are test settings, and they did not all save money: context editing cost 73% more on the short job, while compaction cost 32% less on the long one.